Priya maintains a literature-review agent that reads long papers for hours. She wrote her own code to trim old file contents, summarize the chat and save notes to disk, and the three pieces keep stepping on each other.

The Claude API has first-party versions of all three, and they can run in one session. Tool-result clearing drops old, re-fetchable tool output. Compaction replaces a long conversation with a summary. The memory tool lets the agent write notes to persistent external storage. The Claude Cookbook's context engineering guide (March 20, 2026) runs them together by passing two beta flags and listing both edits in the `"edits"` array of `context_management`. In Python, with thresholds tuned for that demo and not for production:

```python
betas = ["context-management-2025-06-27", "compact-2026-01-12"]
context_management = {
    "edits": [
        {"type": "clear_tool_uses_20250919",
         "trigger": {"type": "input_tokens", "value": 200_000},
         "keep": {"type": "tool_uses", "value": 6},
         "clear_at_least": {"type": "input_tokens", "value": 30_000},
         "exclude_tools": ["memory"]},
        {"type": "compact_20260112",
         "trigger": {"type": "input_tokens", "value": 180_000}},
    ],
}
```